Nothing has arrived at Sofia's receiving server for days. She maintains integrations for a university, and she cannot tell whether things are simply quiet or whether Anthropic is no longer sending to that address.

She can check through the Claude API. The beta call `GET /v1/organizations/webhooks`, with the required header `anthropic-beta: webhooks-2026-10-07`, lists the webhook endpoints that belong to the organization. Each one has a `state` field that reports whether deliveries are sent to it, and the field has two possible values: `"enabled"` and `"disabled"`.

Sofia finds the entry whose `url` matches her server and reads its `state`. A value of `"disabled"` means that deliveries are not being sent there, while `"enabled"` means that they are. If the endpoint belongs to a workspace instead of the organization, it will not appear in this list at all.